**Q: Two quick ones from an agency that's just starting to look at Claude for Government: where do we ask for access, and where is the secure setup documentation?**

New agencies can request access at claude.com/solutions/government. The document you want is Anthropic's FedRAMP Secure Configuration Guide, which is available through Anthropic's trust center. Claude for Government is Anthropic's platform that delivers Claude's coding and agentic work capabilities through a FedRAMP High authorized environment, and Anthropic announced on September 30, 2026 that it was generally available to federal and state agencies. The two items live in different places: the access request goes through the claude.com page, and the guide comes from the trust center.